Every morning a bakery chain wants an agent to start work with yesterday's sales sheet already in place. The agent is defined, its environment exists and the sheet is uploaded; the developer needs the one request that joins them.

In Managed Agents, that request creates a session. The Go pattern fills `anthropic.BetaSessionNewParams` and passes it to the beta method `client.Beta.Sessions.New`:

```go
session, err := client.Beta.Sessions.New(ctx, anthropic.BetaSessionNewParams{
    Agent: anthropic.BetaSessionNewParamsAgentUnion{
        OfString: anthropic.String(agent.ID),
    },
    EnvironmentID: environment.ID,
    AsyncTools: anthropic.BetaManagedAgentsSessionAsyncToolsParamsUnion{
        OfEnabled: &anthropic.BetaManagedAgentsSessionAsyncToolsEnabledParams{},
    },
    Resources: []anthropic.BetaSessionNewParamsResourceUnion{{
        OfFile: &anthropic.BetaManagedAgentsFileResourceParams{
            FileID:    file.ID,
            MountPath: anthropic.String("/data.csv"),
        },
    }},
})
```

`Agent` names an existing agent by ID, `EnvironmentID` selects the environment, and `Resources` mounts the uploaded sheet. `AsyncTools` is a union with no boolean in this pattern: placing the empty struct in `OfEnabled` is what switches async tools on. Agents are persistent, so the bakery stores the agent's ID once and reuses it for each morning's session.